**Q: Do I need to opt in with some parameter before control attestations appear in `GET /v1/compliance/activities`? My calls only set dates and a limit.**

No extra parameter is involved. In the Compliance API, a person's recorded statement about a security control is an attestation, and changes to it arrive in the Activity Feed as Security posture activities with the type `org_security_control_attestation_updated`. An integration that reads the whole feed gets them along with everything else. The exception is an `activity_types[]` filter that leaves them out, and your calls have none.

Seeing none so far can be normal. Your organization must be one that has these activities, and the feed holds only changes made since it began recording them for that organization, so nothing appears until someone makes or changes an attestation.